**Q: Web fetches work in my interactive terminal but get denied under `claude -p`. Same with the Agent SDK. Why?**

The two kinds of run start in different permission modes. Terminal and VS Code sessions of Claude Code start in auto mode by default, where a classifier reviews each fetch. Runs through `claude -p` or the Agent SDK start in Manual mode, and a call that needs approval is denied there. That includes calls to WebFetch, the tool Claude uses to look things up on web pages.

Either start the run in auto mode or add a WebFetch allow rule for the domain to a settings file:

```json
{
  "permissions": {
    "allow": ["WebFetch(domain:example.com)"]
  }
}
```